An agent meant to run on a Sonnet model has four supported choices: `claude-sonnet-4-6`, `claude-sonnet-5`, `claude-sonnet-5-5`, and `claude-sonnet-5-6`. One meant for an Opus model has seven: `claude-opus-4-5-20251101`, `claude-opus-4-6`, `claude-opus-4-7`, `claude-opus-4-8`, `claude-opus-5`, `claude-opus-5-5`, and `claude-opus-5-6`. These are the Sonnet and Opus IDs supported by Claude Managed Agents, a beta feature on the Claude API and Claude Platform on AWS.